`docker compose run --rm setup renew-cert --output=dir:/data` renews the server certificate of an MCP tunnel on Claude Platform (research preview) that was deployed with Docker Compose and programmatic access, the flow in which the setup component authenticates through Workload Identity Federation. Run it from inside the `mcp-tunnel/` deployment directory. Deciding when to run it falls to you as the operator: you monitor the certificate's expiry and renew before that date arrives.